**Early in the task my report-writing agent sent Claude a PDF of survey results. The conversation has since been compacted, and now I need Claude to read a chart in that PDF. Can I just say "see the chart in the PDF from earlier"?**

No, the agent's next request has to include the PDF again. Server-side compaction in the Claude API (beta header `compact-2026-09-04`) replaces older messages with a summary, and that summary is plain text. Images and documents that were in the old messages don't carry over into it.

So once the swap is made, the chart itself is no longer in the conversation. The same rule applies to any image or document from before the summary: when a later request needs the file, send it again.